**Where to begin with very old code**

Test coverage, on-call triage or a single migration are the kinds of small task that suit a first step toward an AI-native software development lifecycle when the codebase is decades old. The most fragile system is the wrong place to begin. Louis Claxton, Reshmi Krishna and Bernard Park, who rank decades-old code as the hardest case they encounter, offer this guidance in Anthropic's December 2026 article "The path to an AI-native SDLC."